A chief of staff needs a slide with the ten integrations that the most employees used in Claude last month. Her analyst planned to download every row and sort it in a spreadsheet.

The Claude API's Get Connector Usage endpoint can return that ranking directly:

```
GET /v1/organizations/analytics/connectors?starting_date=2026-03-01&ending_date=2026-04-01&order_by=distinct_user_count&limit=10
```

No `order` parameter is needed here. `order` is `asc` or `desc`, and it defaults to `desc` when `order_by` names a metric, which gives a top-N ranking. For the endpoint's own sort column, `connector_name`, the default is `asc`. Adding `order=asc` to this request would put the least-used connectors first.

`order` applies to `order_by`, or to the default sort field when `order_by` is omitted; sending it alone returns 400 alongside `group_by[]` or a filter on `product`, `rbac_group_id` or `user_id`. A Claude Enterprise plan and the `read:analytics` key scope are required.